**AI Fluency for Scientists (beta): An Overview**

AI Fluency for Scientists is a Claude Academy course, labeled beta, that gives working scientists a structured program for approaching their work in an AI-fluent way. Its audience is the life sciences. Bench researchers, computational scientists and clinical scientists are all included, and none of them needs prior experience with AI.

The course contains 40 lessons and runs about 3 hours in total. A single lesson takes between 2 and 7 minutes, and most lessons are hands-on exercises carried out in Claude. There is no completion badge at the end.

Three abilities define what a learner should take away. The first is getting help with the analysis of sensitive data without sharing that data. The second is asking for answers that can be checked, meaning that the code, the assumptions and the sources are shown. The third is handing off a whole workflow and then testing whether the result deserves trust.

Alongside these abilities, each learner builds three things:

- **A workspace** in which Claude already knows the learner's research, so the research no longer has to be explained each time.
- **An agent** that finds the new papers in the learner's field and reports back every week.
- **A benchmark** made of five tasks, which shows whether a new model is better at the learner's own work.

A bench scientist who has never used an AI tool is therefore within the intended audience, while someone whose main aim is a badge will not get one from this course.